Nervous about locking out dispatchers, a developer at a regional ambulance-parts distributor refuses to touch any switch with "enforce" in its name. She wants her screening server to see real Claude prompts without stopping them, yet its request log stays empty.

In Inference hooks for Claude Enterprise, watching without blocking is called shadow mode, and it takes two settings together:

1. Under **Failure handling**, set **Mode** to **Shadow mode**.
2. Turn on **Enforce verdicts**.

The second switch is what makes prompts flow to the AI security server; with it off, the server is never contacted. Because **Mode** is **Shadow mode**, a deny blocks nothing. She can confirm the state on the Inference hooks settings page, which shows the badge **Shadow mode — not blocking** while shadow mode is active. Changing these settings needs the `organization:manage` permission, held only by the Owner and Primary owner roles.